**What's the difference between `bedrock-runtime` and `bedrock-mantle`?** *I'm reviewing a design doc that mentions both and I can't tell whether they're aliases.*

They are two distinct Amazon Bedrock endpoints for Claude, and they differ in both the API you call and the way streamed output is encoded.

| Endpoint | API | Streaming format |
|---|---|---|
| `bedrock-runtime` | `InvokeModel` and `Converse` | AWS event-stream encoding |
| `bedrock-mantle` | Messages API at `/anthropic/v1/messages` | SSE streaming |

Anthropic documents `bedrock-mantle` under the name "Claude in Amazon Bedrock". If the design doc talks about `Converse` or `InvokeModel`, it means `bedrock-runtime`. If it posts to `/anthropic/v1/messages` and reads SSE, it means `bedrock-mantle`.